**Can I create the EFS workspace today and choose storage next week?**

*Our cloud team is still finishing the bucket.*

You'll have to wait for them. The Claude Console can't create a workspace with Enterprise Frontier Safeguards (EFS, in beta on Claude Platform) unless a bucket is selected under **Sealed Safety Data storage**, the setting for encrypted prompts, responses, and model reasoning. Only the other setting, **Safety Case and Transcript storage**, can be postponed.

When the bucket is ready but can't be selected during creation, check first that it passed **Test setup**. Should that not solve it, or should the Claude Console fail to finish creating the workspace, contact your Anthropic account team.